An audit trail can show where each check behind a recommendation came from. In one illustrative example from Anthropic, the provider NPI lookup is traced to the NPI Registry MCP, the ICD-10 validation to the ICD-10 Database MCP, the coverage search to the CMS Coverage Database MCP, and the documentation review to uploaded files. Above that trail, Claude has verified the NPI, CPT code, ICD-10 code, and coverage policy, tested the medical necessity criteria, and given its recommendation. The example is the mock Prior Authorization Review on the Claude healthcare solutions page.